**The `mcp_oauth` credential in the Sentry triage quickstart**

The Sentry credential used by the Sentry triage quickstart (`managed-agents/sentry` in anthropics/claude-quickstarts) is an `mcp_oauth` credential stored in an Anthropic vault. It is keyed to the URL of Sentry's hosted MCP server, `https://mcp.sentry.dev/mcp`. Anthropic attaches the credential to the Claude Managed Agent's connection to that server and refreshes it using the stored refresh token. As a result, the session's sandbox never holds a token and the model never sees one.